Two incidents hit a restaurant menu-writing service in one week. A debug log printed one bistro's Claude token where contractors could read it, and a bad migration erased the renewal credential for a café.

The service uses Linked billing in Claude Platform OAuth (a Beta Service), where each customer has an OAuth access token and a refresh token for renewing it. The two incidents have different fixes. The leak is urgent, because whoever holds an access token can bill that customer until the token expires: unlink the bistro first, and then link it again. For the café's lost refresh token, link the café again.

Storage needs fixing as well. Each customer's access token, refresh token and their expiry times belong in a secret store, and the service that refreshes the tokens should be the only one able to read it.